Anthropic's fsi-strip-profile skill (investment-banking plugin, anthropics/financial-services repository) inserts a checkpoint before any company profile slide is built. Claude is told to print an outline to the chat with 4-5 bullet points per item, using actual numbers and no placeholders. It also prints its style choices: fonts, colors as hex codes, and a chart type for each data set. It then asks the user: "Does this outline and visual strategy align with your vision?"